The Activity Feed, the Claude Compliance API's record of activities, keeps exposing a project's lifecycle events after the project itself is gone. That makes it the place to resolve a project-not-found 404: compare the failing project ID with recent `claude_project_created` or `claude_project_deleted` activities. One gap applies. If the organization's retention policy was what deleted the project, no `claude_project_deleted` activity is recorded, so a missing deletion event does not show that the project survives.